**An older snippet uses `org:manage_tunnels`. Safe to copy for a new project?**

*It also sends `mcp-tunnels-2026-05-19`. It runs fine for my colleague, so I figured it's current.*

It runs, but it isn't current. That snippet targets the previous Admin API surface for MCP tunnels on Claude Platform (research preview), which is deprecated and continues to work during a migration window. Build the new project on the Tunnels REST API, where three values differ:

| Item | Deprecated | Replacement |
| --- | --- | --- |
| Path | `/v1/organizations/tunnels` | `/v1/tunnels` |
| Beta header | `mcp-tunnels-2026-05-19` | `mcp-tunnels-2026-06-22` |
| Token scope | `org:manage_tunnels` | `workspace:manage_tunnels` |

The new scope belongs on your Workload Identity Federation (WIF) token. Your colleague's code migrates by updating the same three values.